**I'm new to the Claude API. What exactly gets saved when people talk about caching a prompt?**

What gets saved is Claude's internal working state for the prompt. Before Claude generates a response, it processes the prompt into that state in a step called prefill, which Anthropic describes as the expensive part of handling input. Prompt caching stores the result, known as the key–value cache or KV cache. When a later request starts with the same prefix, meaning the same opening stretch of the prompt, Claude reads the saved state back instead of recomputing it. The saving shows up on the bill because cache reads are charged at a fraction of the full input price.